Every policy change for a Claude Managed Agents sandbox must be proved to stay inside base plus ceiling in openshell-policy, and each failure has a set outcome. Current grants that fail give a non-zero exit in `make check` or CI. Removing grants writes nothing unless the new set fits within the old set and then the ceiling (shrink). A new grant that fails when tested alone beside current grants is skipped, and nothing is written if all new grants fail together (promote). A proposal whose candidate effective policy exceeds the boundary is rejected, or left for a person if unproven, by `grow`.